**Test plan: fixtures for tool search error handling in Python**

A Python client for the Claude API's tool search tool, which discovers deferred tools server-side, can be tested against saved responses. Start from the block that a failed search places in a 200 response:

```python
failed = {
    "type": "tool_search_tool_result",
    "tool_use_id": "srvtoolu_01ABC123",
    "content": {
        "type": "tool_search_tool_result_error",
        "error_code": "invalid_tool_input",
        "error_message": "Invalid regular expression pattern: missing ) at position 1",
    },
}

def search_error(block):
    content = block["content"]
    if content["type"] == "tool_search_tool_result_error":
        return content["error_code"]
    return None

assert search_error(failed) == "invalid_tool_input"
```

Vary `error_code` to build the remaining cases.

| Fixture code | Situation it stands for |
|---|---|
| `invalid_tool_input` | Invalid input, such as a malformed regex or a pattern beyond the 200-character limit |
| `too_many_requests` | The rate limit for tool search operations was exceeded |
| `unavailable` | The search couldn't run, for example after a timeout or during a service outage |

The timeout test must use `unavailable`. Although `execution_time_exceeded` appears among the API's defined values, tool search never sends it, so a fixture built on it would exercise a path that real searches don't reach.

A separate fixture covers a rejected request: an HTTP 400 with the message "Tool reference 'unknown_tool' not found in available tools". It arises when a `tool_reference`, the block that names a discovered tool, points to something absent from the `tools` array. Pair it with an assertion that each discoverable tool has a full definition, like this one:

```json
{"name": "my_tool", "description": "Full description here", "input_schema": {"type": "object"}, "defer_loading": true}
```